A server that writes daily tide-and-surf summaries calls the Claude API with the `ant` CLI and has no person around to sign in. It uses Workload Identity Federation, the authentication route for non-interactive workloads such as CI, servers and containers. Its federation rule needs a workspace ID, so the operator exported `ANTHROPIC_WORKSPACE_ID`, and the value never reached the exchange.

Without a profile, `ant` doesn't pass `ANTHROPIC_WORKSPACE_ID` into the federation exchange. The ID belongs in a federation profile as `workspace_id`, with `ANTHROPIC_PROFILE` set to that profile's name. For an existing federation profile called `surf`:

```sh
ant profile set workspace_id wrkspc_01... --profile surf
ANTHROPIC_PROFILE=surf ant models list
```

`ant profile set` only edits a profile that already exists. `ANTHROPIC_API_KEY` and `ANTHROPIC_AUTH_TOKEN` must stay unset on the server, because either one overrides a profile named in `ANTHROPIC_PROFILE`.